A podcast network's production assistant lets Claude start episode transcriptions that take several minutes. One afternoon an API request fails midway and the program stops. One transcript had finished but was never delivered, and two more jobs are still running with nobody watching them.

The assistant uses async tools on the Claude Messages API, where a slow call is first answered with a running result and its final result follows later. A loop of this kind needs cleanup code that runs whenever it stops, even after a failed request or an error during a wait. The cleanup adds to `messages` the final results that the loop didn't send. It also stops the work of each running call and ends that call with a `failed` result in `messages`.

No API request goes out during cleanup. The added results matter once `messages` is saved and the conversation is sent again later.